Hannah, a data analyst, is approving a very long command in Claude Code. She looks for the usual choice that stops the prompt from coming back, and it is not there. For shorter commands it appears as normal, so she assumes she has found a bug.

The missing choice is deliberate. Claude Code 2.1.235 (August 18, 2026) improved permission dialogs, the prompts that ask before Claude acts, in two ways. Display text and "don't ask again" options were made to always match what a grant would cover. The "don't ask again" option also began to be withheld when the contents cannot be fully displayed.

On 2.1.235 or later, Hannah can read a dialog's wording as an accurate description of what she is granting. When the contents cannot be shown in full, "don't ask again" is not offered.